`resource` and `action` are the two parts of every `rbac_role_permission` row that the Admin API returns for a Claude Enterprise custom role. The `resource` says what the permission applies to: the organization's product features, a connector tool, a connector OAuth scope, one connector, or every connector. The `action` says what is granted on it. An `organization` resource includes `organization_id`, and a `connector_tool` resource includes `connector_id` and `tool_name`:

```json
{
  "type": "rbac_role_permission",
  "resource": {
    "type": "connector_tool",
    "connector_id": "mcpsrv_01WxYzAbCdEfGhIjKlMnOp",
    "tool_name": "search_tickets"
  },
  "action": "use"
}
```